**Q: I built a `SubagentStop` hook on Claude Code 2.1.353 that reads structured output from `last_assistant_message` and blocks bad results. It stopped working. Bug?**

It is a deliberate revert. Claude Code 2.1.353 had let `SubagentStop` hooks block structured output and read it in `last_assistant_message`. Claude Code 2.1.354, released December 21, 2026, reverted both abilities, so a hook written against the 2.1.353 behavior stopped seeing or blocking that output after the update.

The replacement named in that release is a `PreToolUse` hook on `StructuredOutput`. Move your check from the `SubagentStop` event to `PreToolUse`, and target it at `StructuredOutput`.